The results endpoint for Security posture, the Compliance API call that reads an organization's current security control results, returns 404 in these cases:

* The organization is on a plan other than Claude Enterprise.
* It is a Claude Console organization.
* Its Security posture page in claude.ai has been turned off. The 404 lasts until the page is turned on, and a parent organization's key receives it too.

Some organizations also get 404 although all availability conditions hold (Claude Enterprise, Security posture available, Compliance API enabled on the parent organization) and the page has not been turned off.